A lawyer has just become general counsel at a listed company and wants her drafting assistant to know the basics of the company's stock listing. She has only a few minutes between meetings.

The Public Company module (Part 2P) of the cold-start-interview skill, in the corporate-legal plugin of Anthropic's claude-for-legal repository, collects those basics. The interview is modular, so this part runs only when the Public Company module is active, and it takes 3–4 minutes. It opens with three questions: which exchange the company is on (NYSE, Nasdaq or other), when the fiscal year ends, and what the filer status is (large accelerated, accelerated or non-accelerated). The answers are written to `## Public Company` in the plugin config.

If she skipped the module during first setup, she can add it later:

```
/corporate-legal:cold-start-interview --module public
```